**Stream Session Thread Events (Managed Agents API, Amazon Bedrock, beta)**

Stream Session Thread Events is the endpoint that streams a session thread's events in the beta Managed Agents API for Amazon Bedrock. Its method is `GET`, and its path ends in `/stream` after the `session_id` and `thread_id` parameters:

```
GET /anthropic/v1/sessions/{session_id}/threads/{thread_id}/stream
```

In the stream, the result of a built-in tool call can be either a `user.tool_result` event or an `agent.tool_result` event, and the consumer needs to handle both types.